All of the repositories at Yuki's design-tools startup live on github.com, and she would prefer not to bake a broad GitHub credential into the image that runs coding sessions on her servers.

The Claude Code self-hosted runner, part of self-hosted environments (public beta on Team and Enterprise plans), has an option for repositories on github.com. Starting it with `--use-anthropic-git-proxy` asks Anthropic to serve git for the runner's sessions. The environment variable form does the same:

```
CLAUDE_RUNNER_USE_GIT_PROXY=1
```

The runner host needs Git 2.32 or later for this. The runner then routes its `github.com` git traffic through `api.anthropic.com`, so it doesn't need the git host path for `github.com`. Yuki still has to allow that path if she sets `--push-outcome-on-release` or pushes from a `post-session` hook.